Forty-five million kids, families and teachers across 180 countries is the audience that Anthropic's customer case study attributes to ClassDojo. The company behind that figure is listed as small in size, located in North America and working in the education industry. Its AI teaching assistants run on Claude, which ClassDojo accesses through the Claude Platform.